Marisa, a solo employment lawyer, has just answered a string of setup questions and wonders whether she will end up with a long settings document she never reads. She is running the cold-start-interview skill of the legal-builder-hub plugin, in Anthropic's GitHub repository anthropics/claude-for-legal. This skill is the setup interview that asks what kind of lawyer the user is and recommends a starter pack of community legal skills.

The skill tells Claude to keep the written practice profile short. It holds three things: the profile itself, the list of installed skills, and the registry preferences, a registry being a GitHub source of community skills. Claude follows the template at `${CLAUDE_PLUGIN_ROOT}/CLAUDE.md` for the structure and writes the finished file to `~/.claude/plugins/config/claude-for-legal/legal-builder-hub/CLAUDE.md`.